**Do I go to the Claude Console to set up Azure CMEK for a Claude Enterprise organization?**

No, Claude Enterprise uses claude.ai. As an Owner or Primary Owner, open **Organization settings**, go to the **Data and privacy** page (https://claude.ai/admin-settings/data-privacy-controls), and find **Encryption keys**. To begin adding a customer-managed encryption key (CMEK), click **Add key**, give it a **Display name**, and select **Azure Key Vault**. Tick the checkbox confirming that you have read the CMEK documentation, then click **Continue** to reach the key details.

Before finishing, remember that the organization gets only one key, that adding it can't be undone, and that it turns off or changes some features for every user.